**Q: Our work needs real specialist knowledge. Doesn't that automatically mean splitting it across several agents?**

No. Anthropic's "Building Effective AI Agents" guide says to consider first whether one agent equipped with domain-specific skills can solve the problem. For a single domain with established workflows, it recommends a single agent with specialized Skills, because Skills provide deep expertise without the complexity of multi-agent coordination.

The recommendation changes when multiple distinct domains must work together. The guide's example is legal review coordinating with financial analysis. For that situation it recommends a multi-agent system in which each agent has appropriate Skills, an arrangement that provides both specialization and coordination.